**What should I check before reaching for `--force`?**

*`ant apply` exited with `refusing to apply`. A colleague says to force it and move on.*

Read the reason first. `ant apply` (the `ant` CLI's resources-as-files command for the Claude API) prints it after `This plan cannot be applied:`. The usual causes are changes made outside your files:

- A managed resource was edited, archived or deleted, for example in the Claude Console.
- A deployment was paused or unpaused, which includes an automatic pause after a failed run.

`--force` then overwrites the outside edit or creates a replacement resource. Your colleague's shortcut carries a risk: the flag also overwrites any other changes people made, so confirm that there are none before you use it. It also doesn't unpause a deployment, so a paused one stays paused.